**Docker access counts as root on a tunnel host**

Anyone allowed to use Docker on a host running a Claude Enterprise MCP tunnel with Docker Compose should be treated as having root access. The host stores the connect token, the TLS key, and the certificate authority (CA) key, though the last is absent when you supply your own server certificate. These call for file permissions, encryption at rest, and an encrypted backup refreshed whenever a CA or token is new. All of them sit in the deployment's `data/` directory.